The 400 guard on an active Claude Managed Agents dream covers only archiving the dream itself. It applies while the dream, a research-preview memory curation job, is `pending` or `running`, and it does not protect the dream's stores. Archiving or deleting the input memory store mid-run causes the dream to fail with `input_memory_store_unavailable`. Deleting an input session during the run leads to failure with `input_session_unavailable`.